Claude's file creation feature was announced by Anthropic on September 9, 2025. From that date, Claude could create and edit four kinds of files directly in Claude.ai and the desktop app: Excel spreadsheets, documents, PowerPoint slide decks and PDFs. A user describes what is needed and uploads any relevant data, and Claude returns ready-to-use files. Anthropic contrasted this with the earlier way of working, in which users received only text responses or in-app artifacts.